**Q: I assumed the audit log export in Claude Enterprise would let me read what was said in our chats. All I see are IDs. Am I missing a setting?**

You aren't missing anything. The titles and content of chats and projects can't be exported through Claude Enterprise audit logs; only their unique identifiers appear. An entry can tell you that an event affected a particular project or conversation, identified by UUID, but it won't show you the messages.

Chat inputs and outputs come from a different feature, data exports, which Primary Owners can run. Note the role difference: Owners and Primary Owners can both export audit logs, while the export of chat inputs and outputs is described as a Primary Owner capability.